# Tool Reference: AngelList Plugin for Claude

The AngelList plugin, built on AngelList MCP for fund managers, is listed in the Claude marketplace at claude.com/marketplace/plugins/angellist under the line "Turn your fund into something you can talk to." Its listed tools fall into three groups by name.

## Paired tools

Eight subjects have both a get form, with a singular noun, and a list form, with a plural noun.

| Subject | Get form | List form |
|---|---|---|
| Capital accounts | `get_capital_account` | `list_capital_accounts` |
| Capital calls | `get_capital_call` | `list_capital_calls` |
| Distributions | `get_distribution` | `list_distributions` |
| Financial statements | `get_financial_statement` | `list_financial_statements` |
| Closes | `get_close` | `list_closes` |
| Companies | `get_company` | `list_companies` |
| Deployments | `get_deployment` | `list_deployments` |
| Firms | `get_firm` | `list_firms` |

## Document tools

Documents follow a different pattern. The plugin has two tools for them, `get_document` and `download_document`, and the second is named with the verb "download" instead of "get" or "list".

## Other tools

Six more names appear in the tool list alongside the pairs and the document tools. Four of them begin with get:

- `get_me`
- `get_rolling_fund`
- `get_subscription`
- `get_vehicle`

The remaining two begin with list:

- `list_assets`
- `list_partners`

All of these names are written in lowercase, with underscores between the words, and each starts with its verb.